**Overview: the Equity Research plugin for Claude**

Equity Research is a plugin listed in the Claude plugin marketplace at claude.com/marketplace/plugins/equity-research. Its listing summarizes what it offers in one line: "Equity research tools: earnings analysis, initiating coverage reports, and research workflows". The page carries an "Add to Claude" button.

According to the listing, the plugin serves three broad purposes. It analyzes earnings, it generates investment ideas, and it drafts initiating coverage reports. The listing says that this work is done using structured equity research workflows.

Four named uses appear on the page, each paired with a sample prompt:

1. Earnings Analysis
2. Initiating Coverage
3. Idea Generation
4. Morning Note

The first three uses line up with the three purposes. Earnings Analysis corresponds to analyzing earnings, Initiating Coverage corresponds to drafting initiating coverage reports (an analyst's first report on a company), and Idea Generation corresponds to producing investment ideas. Morning Note is the fourth use and is not named in the one-line summary. Its sample prompt reads "Generate a morning note summarizing overnight developments and key catalysts", where a catalyst is an event expected to move a stock's price.